At a sequencing core facility, a bioinformatician is handed two separate files from one experiment, one with expression counts and one with chromatin peaks. The cell lists differ slightly, and she has to line them up before modeling them together.

For MultiVI, the joint RNA and ATAC model covered in the scvi-tools skill of Anthropic's bio-research plugin, separate AnnData objects are an accepted alternative to the recommended MuData format. The condition is that both objects contain the same cells in the same order. The skill's MultiVI reference achieves this by intersecting the cell names and subsetting each object to the result:

```python
adata_rna = sc.read_h5ad("rna.h5ad")
adata_atac = sc.read_h5ad("atac.h5ad")

common_cells = adata_rna.obs_names.intersection(adata_atac.obs_names)
adata_rna = adata_rna[common_cells].copy()
adata_atac = adata_atac[common_cells].copy()
```

Here `sc` is `scanpy`. Because both objects are indexed with the same `common_cells`, their rows now match one to one.